An engineer at a warehouse logistics firm keeps a catalog of the services her team uses, with a row of eligibility facts for each. She is adding the agent that splits shipment log analysis among many helper agents, and she isn't sure whether that capability needs a different HIPAA entry from the parent product.

The capability is dynamic workflows, a beta feature of Claude Managed Agents (header `managed-agents-2026-04-01`). With it, an agent writes a program that runs many agents and combines their results.

One entry covers both. Claude Managed Agents is not eligible for HIPAA, and that status applies to all Managed Agents sub-features, dynamic workflows among them. Turning the `workflows` setting on or off in the agent's `multiagent` block leaves the answer unchanged. She can record "not eligible" for Managed Agents and every sub-feature.